**Turning off auto-fix in Claude Code**

The **Auto-fix** toggle, which has Claude monitor a pull request for CI failures and review comments, also ends that monitoring when you switch it off. It is located in the pull request's **⋯** menu, within the **Changes** card of the Claude Code cloud session. As an alternative to the toggle, you can tell Claude to stop watching the pull request.